ZoomInfo's resolved context graph is what Claude works from when it uses the ZoomInfo plugin, according to the plugin's listing in the Claude plugin marketplace. The listing presents this as the reason that answers are "grounded in your live B2B reality, not generic guesses," where B2B means business-to-business and "your" refers to the person using the plugin.